A design lead notices her team swapping early sketches in one-to-one messages even though nothing in them is confidential. Anthropic's article on how Slack builds human-agent teams explains the pattern. Once genuinely sensitive material is walled off, it says, the main reason work retreats into direct messages (DMs) is discomfort with being seen mid-process, not secrecy. It therefore recommends letting psychological safety drive the line between public and private. People should feel confident doing everyday work in the open, including rough drafts and half-formed questions, and trust coworkers to meet it in good faith. Jaime DeLanghe, Slack's Chief Product Officer, puts it this way: "you gain trust by giving trust." For the design lead, the issue to address is whether her designers feel comfortable showing unfinished sketches.